Limiting the number of searches, listing domains and giving a user location are all configured in one place when you call Claude through the Messages API: the entry in `tools` that declares search. That entry needs a `type` carrying a version and the name `web_search`. This Python call to `claude-opus-5-6` places `max_uses` beside those two keys:

```python
client = anthropic.Anthropic()

response = client.messages.create(
    model="claude-opus-5-6",
    max_tokens=4096,
    messages=[{"role": "user", "content": "Find today's ferry schedule changes in Seattle."}],
    tools=[{"type": "web_search_20260318", "name": "web_search", "max_uses": 5}],
)
```

The dictionary in `tools` is the declaration of the web search tool.